A consultant setting up laptops for an accounting practice wanted a connector to use Anthropic's identity instead of a client that she registers herself. She wrote only the issuer address in the sign-in settings, and the connector never appeared.

Claude Desktop on 3P dropped the entry because the mode was missing. In a `managedMcpServers` entry (one MCP server in the managed configuration), setting `oauth.mode` to `hosted` selects what the in-app configuration window calls "Anthropic-hosted client identity (requires Claude.ai sign-in)". Always write `"mode": "hosted"` explicitly. Without it, the object is read as Bring your own client, which needs `clientId` beside `authorizationServer`. Her object had no `clientId`, so the app discarded it. The fix is one line:

```json
"oauth": {
  "mode": "hosted",
  "authorizationServer": ["<issuer-url>"]
}
```

As the window's label says, this option requires Claude.ai sign-in.